A prompt template with slots for the clock, the account name or the working directory yields different text when those values shift. So do slots for environment, feature flags, model or client version, and developer-controlled instruction files. Relocating the slots to an opening message that is rebuilt each request does not help, since Claude API models with preserved thinking (Claude Mythos 5.1, Sonnet 5.5+, Claude Haiku 5.5, among others) compare earlier messages as well as `system` when validating thinking blocks. All of these are per-session or per-request facts, to be taken out of both places, stated once and updated by appending.